**Worked example: agreeing on a signups count with Claude Tag**

A product team is debating in a channel thread whether signups have slowed. Claude Tag is in the channel as @Claude and is connected to the team's data warehouse.

Dana, a designer who doesn't write SQL, wants the figure before the discussion moves on. The warehouse connection lets anyone in the channel ask, so she posts in the same thread and states both the metric and the period: "@Claude chart daily signups for the past four weeks." The chart appears in the thread with its query while people are still talking.

Luis owns the signups metric. He opens the query to check what it included and what it excluded, and he sees that reactivated accounts were counted. His team doesn't count those as signups, so he replies in the thread: "Leave reactivated accounts out." Luis didn't make the original request, but any team member can correct a chart by replying, and Claude redraws this one from his correction.

The new chart settles the day's question. Luis also wants the rule to hold from now on, so he adds: "Remember for this channel that reactivated accounts don't count as signups." Asking Claude to remember a correction for the channel saves it in channel memory, where Claude Tag keeps such corrections for that channel.

The two replies from Luis did different jobs. The first fixed the chart in front of the team, and the second was the request to use when a change in how a metric is counted should keep applying.